Someone maintaining a PHP subtitle-polishing tool upgrades the Claude SDK and finds that the class and the static-analysis type used to describe the body of a message are no longer under their old names. The developer wants to know what to search for and replace.

In the PHP SDK for Claude API version `2026-10-21`, the content classes are no longer nested under the message class, and their PHPStan types follow the new name:

| Before | After |
| --- | --- |
| `MessageParam\Content` | `MessageContentParam` |
| `BetaMessageParam\Content` | `BetaMessageContentParam` |
| `ContentShape` (PHPStan type) | `MessageContentParamShape` |

Update references to the two classes as well as the PHPStan annotations that mention `ContentShape`. The standard class belongs to `Anthropic\Messages`, and the beta one to `Anthropic\Beta\Messages`. The rename is part of a larger change that turns `MessageParam` into a union with one class for each role.